**Where the outreach guidance lives**

Catching copy that reads as machine-written is the job of `reference/slop_test.md`, while the failure modes that drive owners away are collected in `reference/gotchas.md`. Cadence and structure for each scenario sit in `reference/sequence_patterns.md`, and the approval layout is in `reference/output_template.md`. The owner's voice is stored in `shared/voice-profile.md`, which all skills writing under the owner's name have in common. These five files support outreach-composer, the prospect-outreach skill in Anthropic's small-business plugin.